**Scripting the interrupt loop after an unpause. My exit test is just "status is `idle`". Sufficient? Self-hosted Claude Managed Agents.**

The status alone isn't sufficient, because the events matter too. After each `user.interrupt`, wait a few seconds, read the session's status, and list its events with `order` (`Order` in C# and Go) set to `desc` so that the newest come first. Exit when either condition holds:

* The session is `idle`, and no `session.thread_status_running` event is newer than the last interrupt.
* The session is `idle`, and its newest `session.status_idle` event has a `stop_reason.type` of `budget_reached`.

Otherwise, send another interrupt and check again.